**Q: If I ask the claude-for-legal investigation skill what a witness said about something and the log has nothing, what happens?**

That is a factual query, of the form "what did X say about Y". The internal-investigation skill in Anthropic's employment-legal plugin tells Claude to answer such questions from the investigation log's entries and to cite entry IDs. When the log holds nothing on the topic, the prescribed reply is: "I have not seen any information on [topic] in this investigation log ([N] entries reviewed). This may be worth flagging as a gap." The answer thus states how many entries were reviewed and suggests the topic as a possible evidentiary gap, something that may still need to be gathered.